**One colleague is locked out while everyone else works**

A publishing house finished its move from Claude Team to Enterprise yesterday. Most staff are working normally, but an editor who uses Claude all day has no access, and the admin, Sofia, is asked to find out why.

The editor's seat assignment is the thing to check. During migration, some users may appear as "No seat assigned" rather than being automatically mapped to seat tiers. A user without a seat has no access until an admin corrects the seat assignment.

Sofia should fix the editor's seat and then verify that every user has the correct seat assignment after the cutover, instead of waiting for more complaints. The organization's highest-usage members deserve particular attention. This review is recommended after both self-serve and sales-assisted migrations.